Suppose an inventory agent on Claude Opus 5.6 looks up a product's weekly sales and requests the supplier record without weighing the sales trend. Its developer wants a pause for reasoning at that point and can ask for one in plain language, by placing this sentence in the system prompt:

```text
After each tool result, reflect on what it shows and plan your next step before you act.
```

What the sentence asks for is more interleaved thinking, the name for thinking that Claude does between tool calls.